**Q: My PDFs are missing after I signed in and imported. Would downloading the zip from claude.ai instead bring them along?**

It wouldn't. A member's own claude.ai export never includes the contents of files uploaded to a project's knowledge or attached to a conversation. This is a security policy on claude.ai, and it covers both ways of importing into Claude Desktop on third-party (3P): **Sign in to claude.ai** and **Choose a downloaded file**. Switching paths gives you the same result.

In the imported chats you will still see the messages that referred to an attachment, such as the one where you asked Claude to summarize a PDF, but the PDF itself is not there.